An advisor who can open a prep document does not need its tables narrated in chat. Claude is therefore instructed to begin its reply with the Executive Summary already in the file, write no separate chat version of it, leave the tables where they are, and stop there. The name for this practice is the "Summary-First Convention", and it appears in `/pre-meeting`, the client review preparation skill in the Claude for Financial Advisors plugin from Anthropic.